**How organization deletion appears in the Compliance API**

A request to delete an organization and a deletion carried out through a bulk operation are logged as different events in the Compliance API activity feed. When someone asks for the organization's deletion, the activity type is `org_deletion_requested`. When a bulk operation deletes the organization, the type is `org_deleted_via_bulk`. One query can cover both by passing each to the `activity_types[]` filter.

```
GET /v1/compliance/activities?activity_types[]=org_deletion_requested&activity_types[]=org_deleted_via_bulk
```